A Max or Ultra subscriber who reaches a usage limit in Claude Code might expect the credits bundled with the plan to cover the extra work. They don't. Neither Claude Code nor the Claude web, desktop, and mobile apps accept them, and they also can't pay for usage credits, which extend use past a plan limit. These bundled credits are the monthly API credits included with the Max and Ultra plans.